Three requests make up a summarization prompt suited to a tool-using Claude agent: wrap the summary in tags, carry forward what the next context window needs, and answer in text with no tool calls. Without that last request, a tool call can occasionally replace the summary and leave `content: null`.

```text
Summarize the transcript inside <summary></summary> tags. Include relevant information in the summary for continuing the task in the next context window. Do not call any tools while writing this summary; respond with text only.
```

Outside message threads, this text serves as the `instructions` value for beta threshold compaction.